Service notes for heating contractors are written by workers on machines that the developer doesn't fully configure, so `ANTHROPIC_API_KEY` might be present next to a contractor's token. The developer wants a backstop for that case.

Each contractor's token comes from Linked billing in the Claude Platform OAuth beta. If the key goes out on a request, the Claude API authenticates with it and the request isn't limited to that contractor. The guard for such a process is to put three things on every request:

- the `anthropic-user-profile-id` header, naming the contractor's user profile
- `billing_policy` with `bill_to: "user_profile"`
- the `user-profiles-billing-2026-10-01` beta header

A guarded request that goes out with the key has two possible results: it fails, or it bills the customer named in the header. With the profile header alone, Anthropic bills the developer.